Whether a human or a script is driving decides which `ant` CLI command to use on a Claude Managed Agents session. Someone typing at a terminal attaches with `ant beta:sessions connect`, which cannot run its terminal view non-interactively (the `--web` mode is exempt). A script has no such terminal, so it watches with `ant beta:sessions:events stream` and posts with `ant beta:sessions:events send`:

```sh
ant beta:sessions:events send --session-id "$SID" \
  --event '{type: user.message, content: [{type: text, text: "Summarize X"}]}'
```